While reviewing answer quality, QA lead Hannah opens the Claude Code logs and sees `<REDACTED>` wherever Claude's reply should be. She has been asking testers to paste replies into a spreadsheet instead.

The placeholder is the default for the `response` attribute of Claude Code's `claude_code.assistant_response` OpenTelemetry event. One variable makes the export include the text:

```bash
export CLAUDE_CODE_ENABLE_TELEMETRY=1
export OTEL_LOGS_EXPORTER=otlp
export OTEL_LOG_ASSISTANT_RESPONSES=1
```

Very long replies may not arrive whole, because `response` is truncated at the content limit, which is 60 KB by default. The same event has a `response_length` attribute giving the length of the response text in characters. If `OTEL_LOG_ASSISTANT_RESPONSES` is left unset, `OTEL_LOG_USER_PROMPTS` decides whether response text is included.